Claude Enterprise organizations on seat-based plans see a limited picture in the Usage and Cost Analytics API. For them, `GET /v1/organizations/analytics/cost` and `GET /v1/organizations/analytics/usage` both reflect usage credits only. The usual technique of dividing cost amounts by matching token counts to get an effective per-token rate may therefore fail on these plans. If the rates can't be derived during a cost review, ask the organization for its current rates; a number recalled from memory is not a substitute.